An aquarium's education team relies on an agent that drafts a weekly classroom activity and hands fact-checking to a helper agent. The helper was archived, the weekly job stopped, and the developer needs the repair in the right order.

The job is a scheduled deployment in Claude Managed Agents (beta), which runs one fixed version of its agent on a cron schedule. First, update the agent to remove or replace the archived subagent. Second, update the deployment with the same agent ID in `agent` (`Agent` in C# and Go), moving it to the latest version. Third, unpause it if it is paused. The last two steps in Python:

```python
client.beta.deployments.update(deployment.id, agent="agent_01ghi789")
client.beta.deployments.unpause(deployment.id)
```

A retiring or retired model follows the same sequence, except that step one makes the agent changes for the model.